Stepping down a model tier is a direct capability trade on the Claude API, made one notch at a time against an eval. A project without one finds the eval listed as a prerequisite at the end of its cost-optimization report. The `/claude-api cost-optimize` workflow includes a minimal recipe for making an eval. Where the developer wants something more thorough than that minimal version, the report points to a dedicated command, `/claude-api build-eval`.